**`helm upgrade` after a failure**

`helm upgrade`, repeated exactly as before with the release left installed, is the fix for a failed upgrade of a Claude Enterprise MCP tunnel. Uninstalling belongs to a different case, a failed first install. There, the first command below shows only a failed revision 1, and the second removes the release while keeping the `mcp-tunnel` Secret. Then install the chart again.

```bash
helm history mcp-tunnel -n mcp-tunnel
helm uninstall mcp-tunnel -n mcp-tunnel
```

Use your install's name if it isn't `mcp-tunnel`. Research preview tunnels need release 3.0.0 or later.